**Zoom plugin, `executeWithDegradation`: what happens when a mandatory step lacks scopes?**

The whole chain fails. `executeWithDegradation` is a sample function for your own backend, found in the authorization-patterns reference of the partner-built Zoom plugin for Claude, and it runs a list of Zoom API operations in order. A mandatory step is one marked `required: true`. If the token lacks any scope that such a step needs, the function throws:

```javascript
throw new Error(`Missing required scopes for ${op.name}: ${op.requiredScopes.join(', ')}`);
```

The message names the operation and lists its required scopes, separated by commas. For a required step named `getMeeting` that needs `meeting:read`, the error reads "Missing required scopes for getMeeting: meeting:read".